**Q: How do I run a query through the Salesforce REST API, and how do I get the rest of the results when they don't fit in one response?**

Send your SOQL, Salesforce's query language, to `GET /query` in the `q` parameter. The API reference in the salesforce plugin of Anthropic's claude-tag-plugins repository gives the response shape as `{totalSize, done, records[], nextRecordsUrl?}`, where `nextRecordsUrl` is optional.

There are two ways to fetch the next page. You can call `GET /query/{queryLocator}`, or you can `GET` the `nextRecordsUrl` verbatim, because it is already a full path.

Page size is tuned with a request header whose value ranges from 200 to 2000:

```
Sforce-Query-Options: batchSize=N
```